The ticket handed to a developer at a used-bookstore chain says only "key is called `anthropic-cmek`." He is halfway through the dialog for using that AWS KMS key with Claude and wonders what to type.

That name is the key's alias. For customer-managed encryption keys (CMEK), Claude asks for the key's ARN. Copy it by opening the key under **Customer managed keys** in the AWS KMS console, or take `KeyMetadata.Arn` from the `aws kms create-key` output.

Before pasting, check that the key policy contains the value the dialog shows as **Organization ID for the key policy**. Then paste the ARN into **KMS key ARN** and click **Add**. This step is the same on Claude Platform and Claude Enterprise, but on Claude Enterprise, adding the key can't be undone: it can't be removed or replaced afterward.